Leaf versions `0x01` and `0x02` are the entry formats of the Access Transparency transparency log (beta). Each leaf entry is one version byte followed by canonical JSON of that version's fields. Support for them in `axt-verify`, Anthropic's open-source verifier, depends on the release, because a release rebuilds only the leaf versions already defined when it came out.

| Leaf version | Rebuilt by |
| --- | --- |
| `0x01` | Every `axt-verify` release |
| `0x02` | `v0.2.0` and later |

A release older than `v0.2.0` therefore handles `0x01` leaves only.